A subagent in Claude Code is an agent that Claude spawns via the Agent tool. It gets its own fresh context window, does as much work as it needs to, and then synthesizes its results so that only the final report comes back to the parent. Anthropic's April 15, 2026 session management guide says subagents tend to work well when it is known in advance that a chunk of work will produce a lot of intermediate output that won't be needed again. Codebase search, verification and doc writing are its examples.